**Q: We've been building Messages API agents for a while, and a teammate suggests making computer use our default way to connect Claude to every application. One tool for everything sounds tidy. Good idea?**

I wouldn't make it the default. Computer use is one of the tools that Anthropic provides, but it should be kept for software that has no other way in. Check each application first: if there is another route to it, take that route, and reach for computer use only when none exists.

For other needs there are other options. Code execution and web search run on Anthropic's side, and the Model Context Protocol (MCP) connects Claude to outside services and data without you defining and running every tool yourself.